**Worked example: reporting that a contract has no liability cap**

Suppose a business owner gives Claude a 40-page agreement as a PDF and the contract-review skill of Anthropic's Small Business plugin applies. The agreement turns out to have no limitation-of-liability clause, the clause that caps how much a party can owe.

The skill's gotchas file has Claude read the full document before summarizing. It uses the `pages` parameter to take the PDF in chunks, such as pages 1–10, then 11–20, then 21–40, and analyzes all of them before writing the summary. Along the way, a heading that mentions "Schedule," "Exhibit," or "Appendix" gets an explicit flag and a check that it was read.

With every page read and no cap found, the weak response would be to comment only on the clauses that exist. The owner might then sign thinking liability is limited when it is not. The skill instead treats a standard clause that is absent as a red flag labeled "Missing." The file's Good response reads:

```
Contract has no liability cap.
Claude: "🔴 Missing: No liability cap. This contract contains no limitation-of-liability
clause. Under default law, your exposure is uncapped. Standard practice is to cap at
fees paid in the prior 12 months. Suggest adding: 'Each party's total liability shall
not exceed the fees paid or payable in the 12 months preceding the claim.'"
```

That response names the gap, states the consequence (uncapped exposure under default law), gives the standard practice (a cap at the prior 12 months' fees) and offers wording to add. The plugin says it does not provide legal advice, and its outputs should be reviewed by the owner and, where appropriate, a qualified professional.